At a public library, the reading-recommendation kiosk should remember which series regulars have finished. Its developer declared a tool called `patron_notes` and has spent an afternoon describing its parameters in JSON.

The Claude API's memory tool already covers this: Claude keeps files under `/memories` that persist between conversations, and the application stores them. It is available on all Claude 4 and later models. Because Anthropic provides the tool, the hand-written input schema can be deleted. The declaration has two fields, shown here in Python:

```python
tools=[{"type": "memory_20250818", "name": "memory"}]
```

The kiosk cannot keep `patron_notes` as the name, since `name` must be `memory`. No other setting goes in the entry. The remaining work is a client-side handler that carries out each memory command and rejects paths outside `/memories`.